Developers who want to find security problems in an API while it is still being built, and who work in Claude Code, can find a plugin for that purpose in the Claude marketplace. Its listing describes the job as automating API security directly in Claude Code, so the checks take place within that tool during development. The plugin is named 42Crunch API Security Testing.